**TCP socket keep-alive: set by the SDK, overridable by the developer (Python)**

The TCP socket keep-alive option is set by the Anthropic Python SDK itself, so application code does not need to turn it on. Its purpose is to reduce the impact of idle connection timeouts, which occur on some networks that drop connections after a period of inactivity. It reduces the impact and is no guarantee against dropped connections, so streaming is still worth considering for longer-running requests. To override the keep-alive setting, pass a custom `http_client` option to the client.